# Plugin Activity in the Claude Platform's Beta Organization Analytics API

The beta organization Analytics API on the Claude platform describes plugin use with the `BetaAnalyticsPluginActivity` object. Each object covers one plugin on a given day and reports two kinds of activity: installs and invocations.

Plugin activity can be split along a dimension named by `BetaAnalyticsPluginGroupBy`, whose three values are `"product"`, `"rbac_group_id"` and `"user_id"`. Grouping changes what a row stands for. With `group_by[]=user_id` a row is one (plugin, user) cut, with `rbac_group_id` it is one (plugin, group) cut, and with `product` it is one (plugin, product) cut. The flat `user_id`, `rbac_group_id` and `product` keys on the row carry the cut, and the counts are scoped to it. On this endpoint the products are limited to `cowork`, `claude_code` and `chat_cowork_unified`.

Separate metric objects describe a plugin's use in each of those surfaces. `BetaAnalyticsPluginClaudeCodeMetrics` covers a single plugin's Claude Code activity on a given day, and `BetaAnalyticsPluginCoworkMetrics` does the same for Cowork. Both have a field named `distinct_session_plugin_used_count`, typed as a number or null. In the first object it counts the distinct Claude Code sessions in which the plugin was invoked, and in the second it counts distinct Cowork sessions. The value is null on aggregated rows where a distinct count cannot be computed.

A third object, `BetaAnalyticsPluginChatCoworkUnifiedMetrics`, concerns Chat and Cowork unified, which is Cowork's features inside claude.ai chat. It reports a plugin's use in Cowork sessions that were recorded while members had Chat and Cowork unified turned on.